An interior-design agent's notes mix fabric preferences, a supplier list the studio wants kept word for word, and scheduling chatter. Its developer would like the cleanup to respect those priorities and group the result by client.

Dreams in Claude Managed Agents (research preview on the Claude API) accept an optional `instructions` field, `Instructions` in C# and Go. A dream rebuilds a memory store from that store and past sessions, and the instructions apply throughout the pipeline: what to read closely, what to merge or drop, and how to structure the output store. The field suits high-level guidance such as focus areas, content to preserve unchanged, and store-wide output conventions. In Python:

```python
dream = client.beta.dreams.create(
    inputs=[
        {"type": "memory_store", "memory_store_id": store_id},
        {"type": "sessions", "session_ids": [session_a, session_b]},
    ],
    model="claude-opus-5-6",
    instructions="Focus on fabric preferences; keep the supplier list unchanged; group entries by client.",
)
```

Directives aimed at specific lines generally produce no change.